**We're on a Claude Enterprise plan and relocated our headquarters. I assumed I'd have to swap the card or open a support ticket to get the new address on our invoices. Is that right?**

No, you can edit it yourself. On Claude Enterprise plans, and on sales-assisted Team plans, the billing address can be updated directly in Settings > Billing > Billing Addresses. The change takes effect immediately for future invoices. Updating through the payment method is how Pro, Max and self-serve Team plans handle it, because their billing address automatically matches the payment method's address. Enter the primary place of business that receives the product, as this address determines how taxes are calculated on your Claude purchases.